The trust policy on each IAM role for Enterprise Frontier Safeguards (beta) customer-owned storage on Amazon S3 limits who can use the role. It trusts only roles in Anthropic's AWS account, `804820989669`, whose names start with `anthropic-storage-broker-`. The review role expects the prefix `anthropic-review-broker-` instead. A caller must also be in Anthropic's AWS organization, and must supply your external ID and a source identity from the set permitted for that role. The setup file from the Claude Console contains each role's full policy.